`build-report.mjs`, the full eval viewer of the claude-api skill, applies a size threshold of about 2 MB to attachment files, the input and output artifacts of an eval case. A file under that size is inlined into `report.html`. A larger file is left out of the page and stays available as a download link. The threshold has no role in the lite builder, `build-report-lite.mjs`, which renders no attachments and only links each trace file.